During a dependency review at a real estate listings company, an engineer finds four older model names spread across services that turn listings and internal scripts into vectors. She wants to know which current model corresponds to each.

The names belong to Voyage AI by MongoDB, an embeddings provider that Claude Platform developers can use because Anthropic has no embedding model. All four are previous-generation text embedding models, and each has a successor:

- `voyage-3-large` was followed by `voyage-4-large`.
- `voyage-3.5` was followed by `voyage-4`.
- `voyage-3.5-lite` was followed by `voyage-4-lite`.
- `voyage-code-3` was followed by `voyage-code-4`.

Each older model has a 32,000-token context length and embedding dimensions of 1024 (the default), 256, 512, or 2048, the same figures as its successor. For lifecycle status and the recommended replacement of each one, she checks MongoDB's page "Model deprecations, lifecycle states, and support."